**Writing a runbook for re-authorizing customers who granted `offline_access`. What belongs in it?**

These Linked billing connections (Claude Platform OAuth, beta) have a refresh token, so the runbook needs a billing gap warning: billing through the connection stops at the unlink and resumes when your new code exchange succeeds.

1. Agree on a time with a person who holds the Admin or Billing role in the customer's organization.
2. Unlink the customer if the profile shows as **Linked**.
3. Send them to approve with their existing user profile and the same scope, `offline_access` included.
4. Overwrite the stored `connection_id` and OAuth tokens with the new values.

The profile then reads **Linked** again. Reusing the profile in step 3 keeps the customer's usage history together.